**What values can `installation_preference` have? I want to write a strict enum for it.**

In a Plugin installation setting returned by the Claude API's Plugins API (Claude Enterprise organizations only), `installation_preference` is the setting that the target, either the whole organization or one RBAC Group, holds for the Plugin. The named values are `required`, `auto_install`, `available` and `not_available`. A strict enum is risky, though: a value that the API does not yet name is returned as stored, so a response from `GET /v1/organizations/plugins/{plugin_id}/installation_settings` can contain a string outside those four. Handle the four known values explicitly and give your parser a fallback branch that tolerates anything else.